**Listing Asana tasks for one assignee**

Listing the tasks assigned to someone in Asana takes two parameters, because `assignee` counts as a valid scope only when paired with `workspace`. The other accepted scopes are `project`, `tag` and `section`, each sufficient alone, and one scope must be present. `completed_since`, `modified_since` and `opt_fields` are optional extras. These are the rules for this endpoint:

```
GET /tasks
```

Anthropic's asana-api skill, in the claude-tag-plugins repository, calls it through a script named `scripts/asana_tasks.sh`.